The `/cold-start-interview` skill in Anthropic's claude-for-legal litigation-legal plugin asks solo practitioners how they track statute of limitations (SOL) cutoffs across their caseload. It wants the real method, which might be a calendar, case-management software, a paper docket or memory. The skill treats this question as the solo equivalent of the "materiality / reserve trigger" that it asks in-house counsel about. Its stated reason is that "missing a SOL is the failure mode that ends a solo career."